**Q: Our team has its own rule for when a PIA is required. I assume the claude-for-legal PIA skill just applies that rule and stops there?**

It does more than that. The `pia-generation` skill in the privacy-legal plugin (anthropics/claude-for-legal) tells Claude to check two things when deciding whether a Privacy Impact Assessment (PIA) is needed. The first is your house trigger, the team's own criteria stored in the plugin's configuration. The second is research into the mandatory-assessment triggers for each applicable regime. For that research, the skill instructs Claude to cite primary sources and to verify that they are current. Both matter because the skill notes that a house trigger may not match regulatory triggers: some teams assess everything, and others assess only high-risk activities.